Weeks after a job was priced, a quality engineer needs to trace which old model the geometry came from and which dimensions were changed.

Claude for Manufacturing's `adapt-prior-model.md` has each run that adapts an existing model leave a record. It holds the prior model's reference and version, the new document's reference, each parameter as from → to, the regeneration result, both integrity lists (the bodies and sketches before and after the changes), and the check that the prior model is untouched.

Where she looks depends on the skill that made the call. For a quote, `rfq-to-quote` path B writes these into the geometry estimate, in `base_model_ref`, `document_ref` and `document_integrity`. For a design study, `design-space-explore` writes them into the variant manifest, in `base_model` and a per-variant `document_ref`.